**Ten rounds of tool calls per query**

A query in the TypeScript Model Context Protocol (MCP) chatbot tutorial may lead Claude to request tools repeatedly, but the client allows at most ten rounds of tool calls for that query. The cap is the constant `MAX_TOOL_TURNS`:

```typescript
const MAX_TOOL_TURNS = 10;
```

Claude's guidance on when to reach for tools comes from a two-sentence system prompt: "You are a helpful assistant. Use the available tools when they help answer the question." The tutorial keeps that text in `SYSTEM_PROMPT`.